Aisha, a marketing operations specialist, wants @Claude to use a tool that requires a secret key. Her Slack channel is busy, and she does not want to paste the key into a message.

The place for the key is the credentials of an identity profile, which is a named, reusable bundle of policy for @Claude, the agent that responds when tagged in a connected chat surface. The `config-guide` skill of the claude-tag-troubleshoot plugin describes credentials as secrets that the profile injects for the session's tools. It gives two examples: an API key for an MCP server, and an OAuth token created by a connection. Credentials are scoped to the session and are not visible in chat. With the key held in a profile bound to Aisha's channel agent scope, the session's tools receive it and the conversation does not show it.